**Risk register: an inventory agent on the TypeScript tool runner**

The agent uses the beta tool runner in the Claude TypeScript SDK, and one of its tools adjusts stock counts. Every entry concerns the same rare event: a response that doesn't match its schema, which models later than Claude 5.5 can flag with the stop reason `schema_enforcement_failed`. The runner normally leaves such a turn's tool calls unexecuted.

| Risk | Trigger | Control |
|---|---|---|
| Stock changes before the turn fails | `runToolsEagerly` is on, so a complete call can run before the turn stops | Keep it off for tools with side effects |
| A helper executes the failed calls | `generateToolResponse()` is called on the failed turn | Call it only when the stop reason is `tool_use` |
| Recovery code revives the calls | The failed turn is added as the last message with `pushMessages()` or `setMessagesParams()` | Leave that turn out |
| Our own dispatcher runs a bad call | Code executes a tool call without looking at the stop reason | Verify `tool_use` first |
| A stream ends in an API error | The runner is on a message thread | Handle the error, or run without a thread |

The last row stems from a default. Where message threads are available, the runner uses one unless told otherwise, and only some streams there end with an error when output misses its schema.

Sister services in other languages inherit part of this register. The first two rows hold in Python under the names `run_tools_eagerly` and `generate_tool_call_response()`. The third row holds in PHP. The fourth applies to any code that runs a call from a Claude response itself, whatever the SDK.